**I'm new to in-house employment work. A colleague said that if I run the termination review in Claude for Legal's employment-legal plugin, I can skip sitting down with HR and the manager. True?**

No, that is mistaken. The README of the employment-legal plugin in Anthropic's claude-for-legal repository says that termination review is "NOT a replacement for the conversation with HR and the manager." It describes the review as "a checklist that catches the thing everyone forgot."

The skill itself is invoked like this and performs termination review with high-risk flag detection:

```
/employment-legal:termination-review
```

As with every output of the plugin, the result is a draft for attorney review and not a legal conclusion. A lawyer reviews, verifies, and decides.